**I remember Claude Desktop asking me whether my server needed its exact port. It doesn't ask any more. Did I break a setting?**

Probably not, since that prompt belongs to versions before Claude Desktop v2.37337.0. In those versions, if the preferred port was in use and `autoPort` (the port-conflict field in `.claude/launch.json`) was unset, Claude asked whether the server needed that exact port and stored your answer in `launch.json`.

From v2.37337.0, an unset `autoPort` sends the Code tab's preview server to the next free port. The exception is a server started by an `npm`, `yarn`, `pnpm`, or `bun` script that hardcodes the port or that Claude can't inspect, with no port in `runtimeArgs`; that server stays stopped. To insist on one port, set `"autoPort": false`.